`backgroundOutputPath` is a field that can appear in the JSON text of a Bash or PowerShell result from `claude mcp serve`, the command that runs Claude Code as an MCP server. Its presence means the call left its command running in the background, and its value is the path of the command's output file. A command ends up there when the client sets `run_in_background: true` on the call, or when a foreground command moves to the background at its timeout. The field requires Claude Code v2.1.295 or later.